**Two routes in, depending on the organization**

A consultant building a harvest-planning assistant for an orchard cooperative has been told to run the agents on the cooperative's own server. She can't tell whether she must ask someone for permission or whether the client has already done so.

What she needs is self-hosted Claude Managed Agents, which requires access, and her next step depends on the answer. If nobody has access yet, the request goes to the Anthropic account team. If she belongs to a Claude Console organization that already has access, she signs in to the Claude Console at platform.claude.com and switches to that organization. Consultants can easily end up signed in under a different client's organization, so the switch is worth checking. That Claude Console is separate from the console webpage that the self-hosted server itself serves.